Telling users apart on a hosted MCP server would take something that marks each one, such as a token or a session ID. A server running without authentication over a stateless transport has neither: no token exists in that mode, and the transport supplies no session ID. The `build-mcp-app` skill in Anthropic's `mcp-server-dev` plugin states the result for authless servers as a heading in `abuse-protection.md`: "You don't get a per-user identity".